**We prefer environment variables to skill settings. Is there one that disables Claude Code's `/ship` for everyone?**

Yes. Set `CLAUDE_CODE_DISABLE_SHIP` to `1`. For an organization, one place to put it is under `env` in managed settings. It's an alternative way to turn off both `/ship` and `/steward`, the Claude Code commands that have Claude work on a pull request's feedback and failing checks (`/ship` also opens the pull request if needed and reviews it).

The other route is `skillOverrides` in managed settings, with `"ship-local": "off"` and `"steward": "off"`, where `ship-local` is the skill behind `/ship`.